A product launch, sale, event or announcement can be supported by several social posts that go out over a number of days and build toward that goal. When a user wants to run such a launch week or multi-post campaign through Antwork, the matching skill in the Antwork plugin for Claude is `antwork-campaign`.